**Rounding of timesheet hours in the Small Business plugin's payroll-prep skill: what's the rule?**

It depends on whether the business owner has stated a rounding policy. The payroll-prep skill in Anthropic's Small Business plugin tells Claude to round according to that policy when one exists. When the owner has no policy, the instruction is not to round at all.

In other words, the skill supplies no default rounding increment of its own. With no stated policy, a 6:40 AM clock-in is used as 6:40 AM when hours are normalized into one row per person per day. An owner who wants hours rounded has to state the policy to be applied.